**Q: I keep `DO_NOT_TRACK` set on my machine. Do I have to drop it to use Claude Code Remote Control?**

That depends on your organization. If `DO_NOT_TRACK` or `DISABLE_TELEMETRY` is the only variable you've set that turns off feature-flag evaluation, Remote Control, which links claude.ai/code or the Claude mobile app to your local session, remains available. The exception is an organization that requires Trusted Devices, where you must unset the variable first. There is also a version requirement: with either variable set, you need Claude Code v2.1.283 or later, or v2.1.304 or later in the Claude Desktop app. `CLAUDE_CODE_DISABLE_NONESSENTIAL_TRAFFIC` and `CLAUDE_CODE_DISABLE_FEATURE_FLAGS` are stricter, since setting either one makes Remote Control unavailable.